A team that prefers a Sonnet model for an agent with packaged domain expertise can pick `claude-sonnet-4-6`, `claude-sonnet-5`, `claude-sonnet-5-5`, or `claude-sonnet-5-6`. If it prefers Opus, the choices are `claude-opus-4-5-20251101`, `claude-opus-4-6`, `claude-opus-4-7`, `claude-opus-4-8`, `claude-opus-5`, `claude-opus-5-5`, and `claude-opus-5-6`. Those are the Sonnet and Opus models supported for skills, a beta feature of Claude Managed Agents.